Each time Mei opens a slide deck at her consulting job, she pastes the same long review checklist into the Claude sidebar in PowerPoint. She already has that checklist enabled in her Claude settings as a skill, a package of specialized knowledge and workflow for Claude, and she assumed it worked only in the Claude app.

The pasting is unnecessary. Skills enabled in Claude settings are also available in the Microsoft 365 add-ins: Claude for Excel, PowerPoint, Word, and Outlook. There are two ways to trigger one. Mei can describe her task in ordinary language, and Claude recognizes when a skill applies and uses it automatically, with no separate invocation. Or she can type / in the add-in sidebar, which shows the available skills, and pick one, such as /deck-check or /debug.